**A prospect went quiet on me. Can the Humantic AI plugin for Claude write the follow-up, or does it only do first emails?**

Follow-ups after silence are among the cases that the `sales-email` skill covers. The Claude marketplace listing for the Humantic AI plugin, made by Humantic AI, Inc., says this skill writes or rewrites a sales email matched to the person receiving it. Besides follow-ups after silence, it handles first-pitch emails, rewrites of a draft and replies. It can also produce one message addressed to several stakeholders.